**Cloud scheduled tasks and Desktop scheduled tasks in Claude Code**

Cloud scheduled tasks and Desktop scheduled tasks are the two best options in Claude Code for running Claude on a recurring schedule. Cloud scheduled tasks, formerly called routines, run in the cloud and keep running even when your computer is off; you create them from the web, the Desktop app, or by running `/schedule` in the CLI. Desktop scheduled tasks run on your machine, with direct access to your local files and tools.